The `ant` CLI requests JSON outputs, the structured outputs feature that sets the format of Claude's response, through a YAML body given to `ant messages create`. A `<<'YAML'` heredoc is one way to supply it:

```bash
ant messages create <<'YAML'
model: claude-opus-5-6
max_tokens: 1024
messages:
  - role: user
    content: Extract the contact from John Smith (john@example.com).
output_config:
  format:
    type: json_schema
    schema:
      type: object
      properties:
        name: {type: string}
        email: {type: string}
      required: [name, email]
      additionalProperties: false
YAML
```

The body has `model`, `max_tokens`, `messages` and `output_config`. Nested under `output_config` is `format`, which holds `type: json_schema` and the `schema`. Claude's JSON arrives in the response's text content block.